In a language-school network's admin tool, domain additions and login additions for Claude in Slack appear under the same event name. The developer has been telling them apart by guessing from the hostnames.

There is an exact test. In the Activity Feed, a Claude Tag "proxy rule" is either a Bundle's domain entry or the hosts and paths that get a Bundle credential. A `ccr_agent_proxy_rule_created` event for a credential holds that credential's `id` in `injected_credential_id`. For a domain entry, the field is unset.

Once a rule is known to be a domain entry, its `id` is in `rule_id` on `ccr_agent_proxy_rule_created`, `ccr_agent_proxy_rule_updated` and `ccr_agent_proxy_rule_deleted`, so the developer can follow it by that field. These events are recorded while the Compliance API is on. The Claude Tag API is in beta for Claude Enterprise organizations only.